With `mcp_servers`, a parameter of the Claude API, Claude itself connects straight to a remote Model Context Protocol (MCP) server. The parameter fits when two conditions hold together: the server is accessible by URL, and the application needs only tool support from it. Other needs point elsewhere. A local server, MCP prompts, MCP resources, or a wish for more control over the connection are the cases for the beta MCP helpers in the Anthropic TypeScript SDK, imported from `@anthropic-ai/sdk/helpers/beta/mcp`.